Dictation on Claude Mobile, the feature for speaking prompts in Claude for iOS and Android, is offered to every Claude user. That covers the Free, Pro, Max, Ultra, Team, and Enterprise plans. One qualification applies regardless of plan: dictating in any language other than English is a beta capability.